# Decision Guide: Which MCP Group Owns My Question?

Many Model Context Protocol (MCP) questions touch the wire without belonging to the Transports Working Group (WG). Work through these checks before raising a topic.

**Is it about securing the binding or envelope?** Origin validation, TLS, mTLS, and certificate handling are in scope for the Transports WG, which coordinates them with the Security IG. Broader security requirements stay with the Security IG.

**Is it about how a credential travels?** Credential carriage is something the Transports WG coordinates with the Auth IG. The Transports role is limited to how bindings carry authorization data that has already been agreed.

**Is it about what a credential means or who may do what?** Authorization protocol mechanics, credential and token semantics, application identity, and authorization policy are out of scope for Transports. Authorization mechanics remain with the Auth IG.

**Is it about how a primitive behaves?** Tools, resources, prompts, tasks, agents, and events have application-layer behavior that Transports does not own. That exclusion covers application state, the meaning of an application session, task lifecycle, and event or subscription semantics. Transports joins in only to coordinate where such a feature depends on binding or message-flow behavior.

**Is it about Tasks or events specifically?** Ownership divides as follows.

| Topic | Owner |
| - | - |
| Tasks and durable execution | Tasks and Events WG |
| Event callbacks and subscriptions | Tasks and Events WG |
| Application-level delivery semantics | Tasks and Events WG |
| Binding-specific carriage and guarantees | Transports WG |

The two working groups coordinate where Tasks and durable execution depend on multi-round-trip requests, request association, stateless operation, or binding behavior.